**`limit` on the `Artifact` tool (TypeScript Agent SDK)**

`limit` is an optional number in `ArtifactInput` that sets the most artifacts a listing returns when the `Artifact` tool is called with `action: "list"`. Values run from 1 to 200. When `limit` is absent, a listing of the user's published artifact pages returns up to 25. Any value above 50 requires Agent SDK v0.3.292 or later.

```json
{ "action": "list", "limit": 40 }
```

The `Artifact` tool is off by default in Agent SDK sessions.